**The results of one async tool call, from first update to last**

A Claude API tool call that has been made async can keep working after Claude has heard about it, and it may produce several `tool_result` blocks over its life. Results sent after the first one are late results, and a late result does not have to be final. With `"status": "running"`, it becomes a progress update:

```json
{
  "type": "tool_result",
  "tool_use_id": "toolu_01",
  "content": "Job 31: still running, 40 of 90 files converted so far.",
  "status": "running"
}
```

Two rules govern the `content`. It says that the work is still going, and it repeats nothing already sent except the job ID.

Updates are not free. Every one takes a request from the application and a response from Claude. Output that piles up between requests is therefore gathered and delivered in a single block.

The last of the output sometimes goes out in an update, which leaves nothing new to report when the work ends. The call still deserves a final result with a brief `content`, such as `Job 31 has finished.` A `completed` result without `content` passes the API's checks, but Claude might respond by calling the `wait` tool for more output.

Nothing in the API forces a call to end. The risk appears when an application abandons a conversation, perhaps because the user cancelled or the process shut down, and sends it again later. The latest result still reads `running`, so Claude might wait for something that never comes. If the real outcome can't be delivered, a `failed` result closes the call. For a conversation that is already stopped, this takes no request, because the result counts the next time the conversation is sent.